**Resumable Messages, message threads and Message Batches under zero data retention**

Resumable Messages are a Messages API beta, enabled with the header `anthropic-beta: resumption-2026-10-08`, which is the only beta header the feature requires. They let a long assistant turn pause and finish in a later request. The link between the requests is a resumption token that the API returns to the client at the pause.

Zero data retention (ZDR) eligibility belongs to each feature separately, so the table looks at the combinations.

| What the application uses | Eligible for ZDR? |
| --- | --- |
| Resumable Messages | Yes, and the model's own data retention requirements still apply |
| Message threads without Resumable Messages | No |
| Message threads with Resumable Messages | No |
| Message Batches without Resumable Messages | No |
| Message Batches with Resumable Messages | No |

The first row rests on who keeps the token. The developer holds it, so under ZDR a pause adds no retention. The row has a condition, though: eligibility of the feature doesn't override the data retention requirements of the model that serves the request.

The other four rows come in identical pairs. Turning on Resumable Messages changes nothing for message threads or Message Batches, which are ineligible for ZDR either way.

Holding the token is different from being able to inspect it. The token is opaque, and whoever holds it can't read the output in it. An application that wants to display or store the text of a paused turn takes that text from the response, such as the complete blocks in `content`, and treats the token purely as a value to send back.